Shadow mode in Inference hooks (Claude Enterprise only) still involves waiting on the AI security server in two cases. When **Validate tool calls** is on, a response that produces a tool call frame is held until its verdict arrives. When file checks are on, every checked upload waits for a verdict as well. Enforcement, for its part, adds the server's round trip to the latency of each governed request in the organization. Make verdicts quick, and run load tests ahead of any rollout to a large organization.